**SEP-3415 and the listed MCP Events implementations**

SEP-3415 is the reference point in a caveat attached to the Events column of the MCP Extension Support Matrix, the community-maintained table of client support for official Model Context Protocol (MCP) extensions. Most of the Events implementations listed there were built before SEP-3415 reached Final status, and they track the draft specification. The caveat says "most," not all. Events (`io.modelcontextprotocol/events`) is the extension for subscribing to upstream events and receiving them by poll, push or webhook.